Bilal's test script for a Model Context Protocol (MCP) client opens a channel for change alerts and then waits for the call to return a final answer. It hangs until he interrupts it.

The script waits for something that never comes. Under SEP-2575 ("Make MCP Stateless", Final, created 2025-06-18), a `subscriptions/listen` subscription is long-lived and has no natural completion result. It ends in one of three ways. The client can cancel it, by closing the SSE stream on HTTP or sending `notifications/cancelled` on STDIO. The underlying connection can close, through an HTTP timeout, a TCP disconnect or a STDIO process exit. The server can also tear it down, for example at shutdown. Bilal should wait for `notifications/subscriptions/acknowledged`, which the server sends first, run his checks and then cancel the subscription himself.

SEP-2575 is historical, and the current MCP specification governs present behavior.